A beekeeping logbook app turns hive-inspection notes into tidy reports with Claude. Its developer wraps every request in a homemade stopwatch and wants proper records instead.

The Anthropic Python SDK supports OpenTelemetry tracing, where each operation is recorded as a span. Setup takes four steps: build a `TracerProvider()`, attach a span processor with `provider.add_span_processor(...)`, register the provider with `trace.set_tracer_provider(provider)`, and call the API through a plain `Anthropic()` client.

```python
from anthropic import Anthropic
from opentelemetry import trace
from opentelemetry.sdk.trace import TracerProvider
from opentelemetry.sdk.trace.export import ConsoleSpanExporter, SimpleSpanProcessor

provider = TracerProvider()
provider.add_span_processor(SimpleSpanProcessor(ConsoleSpanExporter()))
trace.set_tracer_provider(provider)

client = Anthropic()
message = client.messages.create(
    model="claude-opus-5-6",
    max_tokens=1024,
    messages=[{"role": "user", "content": "Tidy these hive notes: queen seen, 6 frames brood"}],
)
```

This particular processor prints spans to the console. Order matters: registration has to happen before the first call that should be traced, so it belongs ahead of the first report request.